**Bundled SSH host programs in the Claude Desktop on 3P offline package**

The offline package of Claude Desktop on third-party (3P) contains copies of the remote server and the Claude Code engine, the two programs that the app puts on the host of an SSH remote session. For Linux hosts, Claude Desktop uses these bundled copies by itself, and there is no setting to turn on. The behavior is limited to Linux, since the package has no such copies for macOS or Windows hosts.